**Code review: a Python tool handler for the Claude API**

This handler receives `raw_input`, the serialized JSON arguments of a tool call from Claude. It returns the text that the application places in a `tool_result` block, which is how tool output goes back to Claude.

```python
def handle(raw_input):
    if raw_input == '{"path": "docs/intro"}':
        return "Intro page text. Summarize this in two sentences."
    return "Not found"
```

**Comment 1: the comparison is fragile.** The `if` line matches serialized text character by character. Claude model versions do not all escape Unicode characters and forward slashes the same way in tool inputs, so a check like this can begin failing with newer models. The path here contains a forward slash, which is exactly the kind of character affected. Raw string matching on serialized input should never be used. Parse first with `json.loads()` and compare the resulting value. The JavaScript equivalent is `JSON.parse()`.

**Comment 2: the return value mixes data with a directive.** "Summarize this in two sentences" is our instruction, yet it will be delivered inside the `tool_result` content. That placement is the likely cause whenever Claude refuses to act on a result or asks the user to confirm instructions it contained. Strip the result down to data.

**Revised version:**

```python
import json

def handle(raw_input):
    args = json.loads(raw_input)
    if args["path"] == "docs/intro":
        return "Intro page text."
    return "Not found"
```

**Follow-up for the caller.** The summarizing instruction still needs to reach Claude. Send it in a `user` turn after the `tool_result` block.